An agency director considering AI help with paperwork wonders how staff, supervisors and families would react. Anthropic's case study on Binti, whose child welfare tools are powered by Claude, reports on each group.

Binti CEO Felicia Curcuru said leadership teams are focused on reducing burnout and retaining skilled social workers. "When they see how much time this saves and hear how much their staff appreciates it, adoption happens quickly," she said. On quality, supervisors noted that "AI-assisted reports are consistently more thorough and accurate than what we typically see."

Curcuru also said families are often very open to AI helping with paperwork once it is explained to them. In her words, "They want social workers' full attention, not to watch them taking notes." She added that, because the process can be long, families are excited about technology that helps reduce delays.